Working tools but missing skills and prompts on an MCP server in Claude Code 2.1.282 could be traced to the name the server was configured under, and the fix given was to rename it in the MCP configuration. That release applied this treatment to servers named `anthropic-skills` or `claude-ai`. Version 2.1.283 then removed the reservation of `claude-ai`, restoring skills and prompts for servers with that name.